# Worked example: translating a found snippet to MCP TypeScript SDK v2

A developer finds a published example of a stdio server for the Model Context Protocol (MCP) and wants to use it in a project on SDK v2. The v2 guide in Anthropic's mcp-builder skill anticipates this case: it warns that most published examples and training data show v1 code, which needs translating first.

**Spotting v1.** The snippet imports from `@modelcontextprotocol/sdk/server/mcp.js` and `@modelcontextprotocol/sdk/server/stdio.js`, and it registers its tool through `server.tool(...)`.

**Rewriting the imports.** The first path becomes `@modelcontextprotocol/server`, and the second becomes `@modelcontextprotocol/server/stdio`.

**Replacing the registration call.** SDK v2 removed `server.tool(...)`, so the developer switches to `registerTool`. Had the snippet used `server.resource(...)` or `server.prompt(...)`, which were also removed, those calls would become `registerResource` and `registerPrompt`.

**Restructuring around a factory.** The construction and registration code moves into a `createServer()` function that makes a `new McpServer` with a name and version and returns it. `serveStdio` then receives that function.

```typescript
import { McpServer } from "@modelcontextprotocol/server";
import { serveStdio } from "@modelcontextprotocol/server/stdio";
import * as z from "zod/v4";

function createServer(): McpServer {
  const server = new McpServer({ name: "jira-mcp-server", version: "1.0.0" });

  server.registerTool(
    "example_greet",
    {
      description: "Greet someone by name",
      inputSchema: z.object({ name: z.string() })
    },
    async ({ name }) => ({ content: [{ type: "text", text: `Hello, ${name}!` }] })
  );

  return server;
}

serveStdio(createServer);
console.error("jira-mcp-server running on stdio");
```

**Checking the logging.** On stdio, protocol messages travel over stdout. The startup message therefore goes through `console.error`, which writes to stderr.